**Look-alike `402` and `403` refusals**

If a request billed to a customer fails with `error.type` set to `invalid_request_error` and the word `billing_error` in `error.code`, the response can't tell you which of the two `402` errors occurred. The `403` errors are just as hard to separate in this form. No linked billing error code is included, so match the status and `error.code`, then investigate all the errors that could apply. Log the ID from `x-request-id`. This is how linked billing, in beta under Claude Platform OAuth, reports refusals on `/v1/chat/completions`, apart from a `401` for an access token.